**`helm upgrade` on an unswitched environment after `v1alpha1` is removed**

`helm upgrade` of the self-hosted Claude Managed Agents sandbox chart stops working for an environment that wasn't switched to the Agent Sandbox `v1beta1` API before GKE took `v1alpha1` away. It fails with `no matches for kind "SandboxTemplate"`. The remedy is a reinstall, which must wait until `v1alpha1` has left the cluster's API list and the requirements of the `v1beta1` move are satisfied. Helm's history is lost in the process, whereas sandboxes, volumes, and network policies are kept. Until the reinstall completes, no session is given a sandbox.